**Raised `inferenceStreamIdleTimeoutSec` to 1800. Code sessions still end well before 30 minutes. Bug?**

No, that is expected in Claude Desktop on 3P. The key, shown as "Stream idle timeout" and used only with the Gateway provider, accepts values from 300 to 1,800 seconds, but the Code tab has its own ceiling. Sixteen minutes of silence ends a session on that tab. As a result, any value above 900 has no further effect there, and 1,800 behaves on the Code tab just as 900 does. The setting remains valid at 1,800; the Code tab simply can't use the part above 900.